GL Reconciler, the ledger reconciliation agent in Anthropic's anthropics/financial-services repository, exists both as the `gl-reconciler` Cowork plugin and as a managed-agent template, and the two come from the same source. The template's directory, `managed-agent-cookbooks/gl-reconciler`, is the Managed Agent cookbook: it is what a team uses to deploy the agent as a Claude Managed Agent through the `POST /v1/agents` endpoint.